**I'm new to managing Macs. A colleague's MacBook shows "The OS identity broker is unavailable" when she signs in to Claude Desktop on 3P with her Microsoft work account. What should I check?**

Confirm two things on that Mac: that the Intune Company Portal app is installed, and that the Microsoft Enterprise SSO configuration profile has been deployed to it.

The OS identity broker is the component that shows the system account picker and issues the Microsoft Entra token, so nothing opens in a browser. On macOS it is provided by Company Portal together with the Microsoft Enterprise SSO plug-in, which is why both checks matter. The error tells you that the device doesn't meet the broker's preparation requirements, so finding Company Portal installed is only half of the check.